**How do I restrict Claude in Slack to channels we've signed off on?**

*People keep adding Claude to random public channels. Is there an allowlist approach?*

Any member can invite Claude to a public Slack channel, so the restriction comes from Claude Tag's settings. The pattern has two halves: turn Claude on explicitly in each approved channel, and turn it off by default for everything else.

You handle the first half with the Claude Tag API, a beta for Claude Enterprise organizations only, by setting `enabled` to `true` on each approved channel. The second half needs an organization owner, who switches off the **Enable Claude Tag in Slack** default in claude.ai. Enable the approved channels first, because switching off the default affects channels that are already in use.